Claude models that support adaptive thinking differ in their starting behavior: some think by default, and others do so only when asked. A developer who wants one Claude API request to work across both kinds should request adaptive thinking explicitly, which lets Claude decide whether and how long to reason. That is done by giving the `thinking` parameter this value:

```json
{"type": "adaptive"}
```